**Isn't the anthropics/launch-your-agent repo just the skill folders, with no background reading?**

It has more than that. Beyond the skills in `.claude/skills/`, the repository holds three Markdown files and an example folder. `cma-primitives.md` is an inventory of Claude Managed Agents (CMA) primitives and limits, drawn from the public docs. `interview-to-config.md` gives background on how interview answers map to CMA primitives, the interview being the skill's first phase, in which it asks what you want to build. `examples-bank.md` collects sourced example agents and production proof points. The `ui/` folder contains an example overview page and build sheet.